Priya runs support tooling for a furniture retailer. She is building a chat window on top of an agent session and needs three things: to load the history when a customer reopens the page, to pass along what the customer types, and to show activity as it happens.

The beta Managed Agents API on Amazon Bedrock has one session event endpoint for each job:

```
GET  /anthropic/v1/sessions/{session_id}/events
POST /anthropic/v1/sessions/{session_id}/events
GET  /anthropic/v1/sessions/{session_id}/events/stream
```

The first is List Events, which lists the session's events. The second is Send Events, which sends events to the session. The third is Stream Events, which streams them. List Events and Send Events share a path and differ only by HTTP method, while Stream Events is a `GET` with `/stream` added. Priya puts her session's identifier in place of `{session_id}` in all three.